**`server-side-fallback-*` beta header values**

The `server-side-fallback-*` values of the `anthropic-beta` header enable the `fallbacks` parameter of the Claude Messages API, which re-runs a declined request on another model. The array form, such as `"fallbacks": [{"model": "claude-opus-4-8"}]`, works with `server-side-fallback-2026-06-01` or `server-side-fallback-2026-07-01`. The scalar form, `fallbacks: "default"`, needs `server-side-fallback-2026-07-01`. Any other `server-side-fallback-*` value returns a 400.